# Test plan for a parser of Claude usage responses

These cases cover code that reads `GET /v1/organizations/analytics/usage`, an endpoint of the beta Usage and Cost Analytics API. The fixture is a raw response for a query grouped by model, loaded as a Python dict named `body`.

**Case 1: the envelope.** Four fields sit at the top level. `data` lists the rows, `has_more` is a boolean, `next_page` is a token like `page_V2mQ4dkt9HcbX3pLr...`, and `data_refreshed_at` is a timestamp.

**Case 2: null dimensions.** Each row has `starting_at`, `ending_at`, `group` and `usage`. Only `model` was grouped, so the parser must accept `null` elsewhere in `group`.

**Case 3: nested token fields.** Cache creation is an object with a 5-minute and a 1-hour count, not a single number. Uncached input and cache reads are separate fields.

```python
row = body["data"][0]
for name in ("workspace_id", "api_key_id", "actor"):
    assert row["group"][name] is None

u = row["usage"]
created = (
    u["cache_creation"]["ephemeral_5m_input_tokens"]
    + u["cache_creation"]["ephemeral_1h_input_tokens"]
)
parts = (
    u["uncached_input_tokens"]
    + created
    + u["cache_read_input_tokens"]
    + u["output_tokens"]
)
assert parts == u["total_tokens"]
```

With fixture values of 1,284,500 uncached, 215,300 created, 3,200,000 read from cache and 891,000 output, both sides equal 5,590,800.

**Case 4: counters that are not tokens.** The parser stores `requests` and `server_tool_use.web_search_requests` in their own columns.

**Case 5: row count through the SDK.** A test that passes `limit=10` to the Python SDK's `client.beta.organization.analytics.usage.list(...)` must not assert a maximum of ten rows. That argument only sizes each page. The SDK, like the `ant` CLI, fetches the remaining pages as results are read.